**Can I handle both approval codes as one?**

Question: My error map sends `approval_required` and `grant_required` to the same "workspace not approved for storage" message. They sound like synonyms.

Answer: Split them, because they concern different approvals. Both can come from the Admin API request that attaches External Storage (customer-owned storage) to a workspace in Enterprise Frontier Safeguards, which is in beta. `grant_required` means Anthropic's approval for customer-owned storage doesn't cover the workspace. `approval_required` is about Anthropic's approval to turn off Anthropic Human Review. Your current message describes only the first, so anyone who receives `approval_required` would be sent after the wrong approval. For that code, point them to getting approval to turn off Anthropic Human Review, which is covered in setting up Enterprise Frontier Safeguards on Claude Platform.